**MCP Authorization Extensions**

Authorization Extensions is the part of the Model Context Protocol (MCP) documentation that covers machine-to-machine authorization and enterprise-managed authorization. It sits alongside the Authorization Specification, which holds the full requirements for MCP's OAuth 2.1 flow over HTTP-based transports. In that core flow, an MCP client acts on behalf of a user who logs in and consents through a browser.